A team that wants one Zoom Virtual Agent campaign strategy running on its website and inside its native mobile wrappers has a documented path in the Zoom plugin for Claude. That plugin is partner-built and lives in the anthropics/knowledge-work-plugins repository on GitHub. Among its general use cases, the one written for this goal carries the title "Virtual Agent Campaign Web and Mobile Wrapper".